The `name` field of a `configs` object selects which tool that object applies to. In Claude Managed Agents (beta header `managed-agents-2026-04-01`), `configs` is the array of per-tool settings inside the `agent_toolset_20260401` toolset entry, and `name` takes a tool name such as `bash`, `web_fetch` or `web_search`. Adding `"enabled": false` next to the name switches the selected tool off:

```json
"configs": [
  { "name": "web_search", "enabled": false }
]
```

This example addresses `web_search` only. Turning off a second tool takes a second object with that tool's name.